Suppose 5% of the reports reaching a model in production are scans. An eval for that task should then draw roughly 5% of its cases from scanned reports, and every other kind of unusual input that still turns up should likewise get about its real-world proportion. Such inputs are known as edge cases, and Claude Academy's Introduction to Evals course calls this proportional matching stratifying them.